**So if the Common Room plugin knows what we sell, my call prep should be about our product and not boilerplate tips. Have I got that right?**

Yes. The my-company-context.md reference in the Common Room plugin, part of Anthropic's knowledge-work-plugins repository, says call prep should use company context to frame talking points around the user's product value rather than generic advice. The same context also feeds account research. In the reasoning step there, findings are positioned relative to the user's ideal customer profile (ICP), and the file illustrates this with the phrasing "This account fits your ICP because..."